# Decision guide: what does a claude-tag-plugins change require?

The anthropics/claude-tag-plugins repository on GitHub holds plugins that connect @claude to SaaS services. In each plugin, `SKILL.md` is the connection guide and list of core operations, `references/` holds endpoint catalogs, and `scripts/`, where present, holds executable helpers. These questions route common situations to the rule in CONTRIBUTING.md.

**Did an API endpoint change?** Update the relevant `references/*.md` file. When `SKILL.md` also documents the operation, update both.

**Did a script change?** Test it against the real service before opening the pull request. The script also has to meet the standing rules:

- It is written in POSIX `sh` or `bash`.
- It depends on nothing other than `curl` and `jq`.
- It is executable (`chmod +x`).
- Success exits `0`.
- Any request or API error exits `1` and sends its message to stderr.

**Does the `SKILL.md` edit include a specific performance number or a benchmark claim?** Such a statement needs a citation, and without one it stays out.

**Is `SKILL.md` filling up with API detail?** The guidelines ask for qualitative prose there and leave the detail to the API reference docs.

**Is the matter a security issue?** The place to look for reporting is SECURITY.md.

**Is it about conduct?** The Contributor Covenant Code of Conduct applies to the project, and opensource@anthropic.com is the contact for enforcement.